Helen, an operations director, spends much of her week reminding marketing, finance, and support staff to follow agreed procedures, and little time asking whether the procedures are any good. Anthropic describes Cowork plugins as a way to shift that balance. A plugin bundles skills, connectors, slash commands, and sub-agents, and it carries context about how a team works. Anthropic says that as a team builds and shares plugins, Claude becomes a cross-functional expert. The reason it gives is that the rich context people share gets baked into every relevant interaction. The claimed result is that leaders and admins "can spend less time enforcing processes and more time improving them." For Helen, the step is to have each team build its procedures into a plugin and share it.